There is a single chance to see the full value of a new cross-organization usage key in Claude for Government: right after **Create key** is clicked and before **Done**. Copy it at that moment and keep it in a safe place. To get to that point, turn on the tenant's **Tenant usage keys** setting, open the tenant admin portal's **Settings > Admin API keys** page, pick **Usage and cost reports** under **This key can read**, and type a name. The result is a tenant usage key, which is a beta feature.